Owen selected **User prompts** and **Tool inputs** for his company's Cowork event export, but sessions on the finance team's laptops deliver tool arguments with no prompt text. He suspects a bug.

The behavior is intended. Cowork monitoring, on Team and Enterprise plans, has two content settings: the organization's **Content capture** checkboxes and the `otlpContentCapture` key deployed to each device. A Cowork session that runs on the user's computer follows both. When both are set, events carry only the content that both include. When only one is set, events carry what that one includes.

The finance laptops have a key that lists only `toolDetails`, so their sessions carry tool inputs and no prompt text. To get prompts from them, Owen adds `userPrompts` to the key through device management, and the change applies once Claude Desktop restarts.